A freshly created Claude workspace starts without the settings of your other workspaces, which matters when you add workspaces to separate customers by zero data retention (ZDR) eligibility. Check its spend and rate limits before using it. If you use US-only inference, check its data residency settings too. A company that signed ZDR terms outside the Verification Portal has one more step: ask the Anthropic account team before sending traffic through the new workspace.